To turn raw interviews into material for a report on UK electronic music, a team needs summaries of key takeaways, quotes that capture unique perspectives, themes emerging across several interviews, and insights filed under economic impact, cultural significance or policy challenges. Claude produces these through a series of prompts, working on otter.ai transcripts uploaded to dedicated Claude projects. Anthropic's case study describes this as the interview workflow of Audience Strategies.